Reviewing a pull request for a theatre's stage-management assistant, a senior engineer spots the one-hour setting written beside the script text, one level too high. The author had guessed at the nesting while trying to keep the long script reusable through rehearsal breaks.

Manual prompt caching of a system prompt on the Claude API has two levels. A block in the `system` array holds three siblings: `type: "text"`, `text` and `cache_control`. The explicit time-to-live, `ttl`, belongs one level deeper, inside the `cache_control` object next to `type: "ephemeral"`. The corrected TypeScript SDK call:

```typescript
const response = await client.messages.create({
  model: "claude-opus-5-6",
  max_tokens: 16000,
  system: [
    {
      type: "text",
      text: playScript,
      cache_control: { type: "ephemeral", ttl: "1h" },
    },
  ],
  messages: [{ role: "user", content: "List the props in act two" }],
});
```

Leaving `ttl` out of `cache_control` gives the default of 5 minutes.